**Finding the profile that got there first**

Whether the customer has another profile showing **Linked** at platform.claude.com/customers/user-profiles decides the fix for an organization conflict in linked billing (Claude Platform OAuth, beta). With no such profile, the person might have chosen an organization belonging to another of your customers and should re-approve, checking their choice. With one, either use it for billing or unlink it and re-approve using the refused profile. Ask the customer whether the linked organization is theirs, as Anthropic doesn't display it. This applies to `user_profile_already_linked` when its description starts `This organization already has an active connection`.